**How do I audit which certificate authorities a setup token left on my Claude Enterprise MCP tunnel? We have several installs, and one is shut down.**

Compare fingerprints, once for each setup token. Revoking a token doesn't remove a certificate authority (CA) that it added.

Print the CA fingerprint of every install of the tunnel, including the stopped one and any that share a cluster or host. On Helm, use each install's own name and cluster context. On Docker Compose, use its own deployment directory. An added host uses its first host's CA.

Then ask an Owner to compare your fingerprints with **Certificates** on the tunnel's page in claude.ai. If your network has a forward proxy, don't expect its CA among them.